Effectiveness, efficiency, ethics, and safety are four commitments to maintain while working with AI. Alongside them goes a particular attitude: AI is treated as a partner in thinking and not merely as a tool. Both pieces of advice come from the closing lesson of "AI Fluency: Framework and Foundations", the Claude Academy course, which presents them as preparation for the future of human-AI collaboration.